**What a compliance review notice is in the Claude API**

*Q: I'm new to the compliance side of the Claude API and keep running into `BetaComplianceReviewNotice`. What does that object represent? Is it always tied to a specific case?*

`BetaComplianceReviewNotice` is the object, in the beta Compliance review part of the Claude API, that represents a message from Anthropic to an organization. It isn't limited to individual cases: a notice can concern the organization's review cases, or it can concern the organization as a whole. Examples of what a notice can be include a request to respond by a date, a warning, and a question. To read one, call `GET /v1/compliance/review/notices/{notice_id}`, the Get Review Notice endpoint, which an Admin API key with the `read:compliance_review_cases` scope can call.